**Having Claude operate your screen**

When a task calls for Claude to act on your screen itself, clicking, typing, and navigating, the Claude Cowork capability involved is computer use. Keep the Claude Desktop app open on the machine, because a cloud session reaches your screen only through it. Pro, Max, and Ultra plans have it. Team and Enterprise get it as a beta that reaches organizations gradually, where tasks begun with the "Cowork" option don't support it; it works after an owner turns it on, in the new Claude experience that merges chat and Cowork.